# Vocabulary for IAM policy authors on Claude Platform on AWS

**Service prefix.** Claude Platform on AWS relies on AWS IAM to decide who may call what, and its actions live under the prefix `aws-external-anthropic`.

**Action.** Every API route maps to one IAM action. Names follow the AWS `VerbNoun` convention, with verbs chosen so that the wildcards `Get*` and `List*` mark out a clean read-only boundary. Routes that look closely related can still need different actions:

| Request | Action |
| --- | --- |
| `POST /v1/messages` | `CreateInference` |
| `POST /v1/messages/count_tokens` | `CountTokens` |
| `POST /v1/messages/batches` | `CreateBatchInference` |
| `POST /v1/files` | `CreateFile` |
| `DELETE /v1/files/{id}` | `DeleteFile` |
| `GET /v1/models/{id}` | `GetModel` |

**List action.** A request for a whole collection uses a `List` verb. `ListFiles` authorizes `GET /v1/files`, `ListSkills` authorizes `GET /v1/skills`, and `ListModels` authorizes `GET /v1/models`.

**Resource type.** The service's resource type is `workspace`.

**Workspace ARN.** A workspace is identified in AWS by a name of this shape:

```text
arn:aws:aws-external-anthropic:{region}:{account-id}:workspace/{workspace-id}
```

The region is filled in every time and matches the region to which the workspace is bound. The last segment is the tagged workspace ID, which starts with `wrkspc_` and is the value that requests carry in the `anthropic-workspace-id` header.

**Managed policy.** Common access patterns are covered by ready-made policies, among them `AnthropicReadOnlyAccess`, `AnthropicInferenceAccess` and `AnthropicLimitedAccess`.